Webhook subscriptions could pile up on an MCP (Model Context Protocol) server until its resources run out, whether through abandoned clients or deliberate flooding. Unrefreshed subscriptions therefore lapse at the time to live that the server granted. The choice has a cost attached: granting a long or no-expiry lifetime means the server knowingly takes on the retention. SEP-3415, the Events extension (created 2026-10-05), pairs this expiry with limits that are reported through the `ResourceExhausted` error.